During code review at a bicycle-courier company, a teammate asks why the loop that resumes following an agent after a disconnect begins by skipping two event types. The loop follows the Python reconnect pattern for a Claude Managed Agents (beta) session stream, where `seen_event_ids` holds the IDs from the session's event history:

```python
for event in stream:
    if event.type == "event_start" or event.type == "event_delta":
        # Delta previews aren't enabled on this connection.
        continue
    if event.id in seen_event_ids:
        continue
    seen_event_ids.add(event.id)
```

Delta previews are the way to render response text while the model is still generating it, and this connection doesn't have them enabled. The loop therefore continues past `event_start` and `event_delta`. That type check sits first, so the code reads `event.id` only for events of other types.